Three different input charges can appear when a sewing-pattern shop's help bot resends its long sizing guide with every customer question, and the shop's developer wants to know which tokens fall under which charge before asking Claude to reuse the guide.

The feature is prompt caching on the Claude Messages API, which lets a request resume from a previously processed prompt prefix. Its input billing has three parts:

- **Cache writes**, when the guide is stored: 25 percent more than base input tokens with the 5-minute TTL (cache lifetime), or 2x base input tokens with the 1-hour TTL.
- **Cache reads**, when a later request reuses the guide: a fraction of the base input token price. Each model has its own multiplier, so the developer looks up the one for the model in use.
- **Regular input tokens**, for uncached content such as the customer's new question.